**What is the nCino MCP in the Claude marketplace actually for? I run our nCino setup and I'm not sure whether it's aimed at me.**

It is aimed at administrators like you. The nCino MCP is a connector listed in the Claude marketplace that links Claude to your nCino environment. Its purpose, as the listing puts it, is to "manage and troubleshoot your nCino configuration with Claude." In practice that means an administrator works through conversation, asking Claude questions and making requests, instead of clicking through the nCino console to find and check things. MCP refers to the Model Context Protocol, the open protocol the connector is built on.